A blocker deep dive is a follow-up request to Claude in Claude.ai, made after Claude has created a status tracker. It pulls together all the conversations related to one blocker so that the full context is clear. For example:

```
The tracker shows Lisa's been blocked on approval for 4 days. Find every mention of this blocker across Slack, email, and meeting notes. I need to see the complete escalation history and current status.
```